**Q: What specific downsides of sessions does the sessionless MCP proposal name? I need them for a design review.**

SEP-2567, the Model Context Protocol (MCP) proposal created on 2026-03-11, names three constraints that the session abstraction adds: fixed cardinality, undefined lifetime, and list endpoints (such as `tools/list`) that cannot be cached across session boundaries. Its position is that these constraints come without corresponding benefit, because application state can be served by explicit identifiers instead. A server can hand out an identifier like a `basket_id` and have later tool calls pass it back, with no session involved. For the review, note that SEP-2567 has Final status and is a historical record; the current MCP specification and changelog carry the authoritative requirements.